Transport and proxy types come straight from the HTTP library once a project is on the `anthropic` Python SDK 1.x, whose HTTP layer is `httpx2`, the maintained fork of `httpx`. The SDK's own aliases for them were removed. A proxy formerly typed as `anthropic.ProxiesTypes` or `anthropic._types.ProxiesDict` is now typed as `httpx2.Proxy`. An async transport once labelled `anthropic._types.AsyncTransport` uses `httpx2.AsyncBaseTransport`, and whatever referred to `anthropic.Transport` uses `httpx2.BaseTransport`.

```python
from httpx2 import AsyncBaseTransport, BaseTransport, Proxy
```